**Q: The MCP Inspector runs on my desktop and I'd like to open it from my laptop on the same home network. Do I need to configure an origin list or some dangerous flag?**

Neither is needed. Start the Inspector with `HOST` set to the desktop's own LAN address:

```
HOST=192.168.1.50
```

Then browse from the laptop to `http://192.168.1.50:6274`. The default allow-list of browser origins follows whichever host you bind, so that origin is accepted with no further configuration. Because this is a specific address and not a wildcard such as `0.0.0.0`, it needs no opt-in flag either.

The MCP Inspector's backend spawns processes, so keep authentication on and don't set `DANGEROUSLY_OMIT_AUTH`.